**Q: My Claude Slides deck is far too long and needs an overhaul, but I spent an hour adjusting a few slides by hand. What's the right way to ask for a rework?**

For a change to a whole Claude artifact, ask in the conversation. Requests like "Cut this to five slides" or "Restyle this in our design system" work well.

Since you've edited the deck by hand, add one thing: say what to keep. That applies whenever you ask Claude to rework a deck or a design that you've changed yourself. For instance: "Cut this to five slides, and keep the title slide and the pricing slide as I edited them."